**From the kind of failure to the Claude API error**

A faulty request to the Claude API produces `invalid_request_error` (400), and an oversized one produces `request_too_large` (413). Credential trouble is `authentication_error` (401), payment trouble is `billing_error` (402), and missing permission is `permission_error` (403). A missing resource gives `not_found_error` (404), while a clash with a resource's current state gives `conflict_error` (409). Hitting a rate limit yields `rate_limit_error` (429). An unexpected internal failure is `api_error` (500), a processing timeout is `timeout_error` (504), and temporary overload is `overloaded_error` (529).